**Q: My Zoom Contact Center app has no engagement context. I assume the app manifest is the first thing to look at, right?**

Not according to the Zoom plugin, the partner-built Claude plugin in anthropics/knowledge-work-plugins. Its Contact Center troubleshooting guide, "Common Drift and Breaks", puts the manifest last of three checks. Begin by confirming the running context, since an app that is not running in Contact Center context is one likely cause of the symptom. Next, confirm that the capabilities include the engagement APIs and events; the guide lists SDK capabilities missing from `config` as another likely cause. The third check is to confirm the app manifest and the feature toggles.